Two containers are writing logs, and the new hire supporting a theater's seating-inventory tools doesn't know which one explains why Claude can't fetch a seat map. In a Claude Enterprise MCP tunnel, the installed software, called the tunnel stack, offers two logs for diagnosis, and each answers a different question.

* `tunnel-client` shows whether Anthropic accepted the connect token. The line to search for is `relay authenticated`.
* `mcp-proxy` shows TLS handshake failures, logged as `tls handshake failed` or `refused inner TLS handshake`, and a `request completed` line that carries the MCP server's response in `status`.

A few commands against these logs, run on each install, tell the new hire whether the failure comes from the connection, the certificate, or the seating server itself. For a research preview tunnel in claude.ai, the checks require release 3.0.0 or later.